# Helm and Docker Compose side by side in an MCP tunnel upgrade

Claude Enterprise MCP tunnels upgrade through the same sequence on Kubernetes and on Docker Compose. Both begin from the chart version and three `sha256:` digests listed on the MCP tunnel releases page. Registry values won't do, as older signed releases also pass the signature check. On both, images to which you added a forward proxy's CA are rebuilt on the new release, and their new digests are pinned. After that, the two deployments part ways.

| | Helm | Docker Compose |
| --- | --- | --- |
| File to work with | `rendered.yaml`, produced from `values.yaml` | `.env` |
| Preparation | Render the chart at the verified version and digest | Set `PROXY_IMAGE` and `TUNNEL_CLIENT_IMAGE` to the new digests, keeping any image already rebuilt and pinned for this release |
| Allowed digests | Every `image` must be verified or built for this release, or you stop | Only verified or self-built digests |
| Applying | Use the new chart version and digest, and record them | A single host can keep serving with the no-gap procedure |

The Helm rendering runs from the directory where `values.yaml` lives:

```bash
helm template mcp-tunnel \
  oci://us-docker.pkg.dev/anthropic-public-registry/charts/tunnel:<chart-version>@<chart-digest> \
  -n mcp-tunnel \
  -f values.yaml > rendered.yaml
```

Never deploy chart 3 over a research preview install of chart 2.

Two rows have reasons worth knowing. Kubernetes operators record the chart version and digest because later changes need them. Compose operators restrict `PROXY_IMAGE` to trusted digests because that image is also what the daily renewal runs.